Re-running failures at higher effort is a cost policy for Claude Platform workloads whose results can be checked, for example by tests. Effort is the Claude API parameter that governs how much thinking, tool calling and self-verification a model does. Under this policy, every task first runs at a low effort level, and only the tasks that fail the check run again at a higher level. For checkable tasks, this costs less than holding a single fixed effort setting across the whole workload.